Creating, modifying, pausing and spending are all outside what one of Adspirer's Claude marketplace plugins is able to do. For campaign execution, the recommendation in that plugin's listing is Adspirer Search Ads, Social Ads or Retail Media Ads. The plugin limited to reading and analyzing advertising and analytics data, a restriction that is deliberate, is Adspirer Marketing Analytics & Attribution.